**How can I tell that my Okta email mapping fix for Claude really worked?**

After the fix and any cleanup on your Enterprise plan or Console organization using SCIM provisioning, check the logs and try a real login.

Take a sample of provisioned people and confirm that each email in the provisioning log matches the email format that single sign-on (SSO) sends. Then ask an affected person to clear browser cookies for claude.ai and log in via SSO. They should land directly in your organization's workspace without an error.

If the emails are updated but someone still can't log in, look for rogue free organizations or ghost accounts (seats provisioned under the wrong email). Clear cookies, retry, and contact Claude Support if the problem persists.